The operations lead at a video game studio has inherited workloads on three different clouds. Each provider offers its own discount deals, and he wants one place to plan, buy and track them all without paying for another tool.

Archera describes itself as a free platform, and an AWS partner, for planning, buying and managing cloud commitments across AWS, Azure and Google Cloud. The commitments it covers are Reserved Instances, Savings Plans and Committed Use Discounts. The company's stated aim is that it "enables companies to understand and commit to the cloud on the best terms for their business".

Archera does charge a premium on one product, its Guaranteed Commitments, and only when a customer chooses to buy them. The operations lead can reach the platform from Claude through the Archera connector in the Claude marketplace on claude.com, using its "Add to Claude" link.